**Q: How are permissions set on an OAuth-scoped PagerDuty token?**

They are set through scopes, which name what the token covers, and those scopes are specified when the token is created. This is how the PagerDuty API reference in the `pagerduty-api` skill of Anthropic's claude-tag-plugins repository describes OAuth-scoped tokens, giving `incidents.read` and `schedules.read` as example scopes. The reference lists this as one of three token types. Read-only account tokens cannot mutate anything, user tokens inherit their user's role, and OAuth-scoped tokens have the scopes that were chosen at creation.